**Which setting cuts thinking spend on Claude Opus 5.6?**

*A teammate says leaving the thinking text out of the response makes it free, so we only need to avoid asking for summaries. True?*

Your teammate is mistaken. Claude Opus 5.6 bills thinking tokens as output tokens even when the response doesn't return their text, and empty `thinking` blocks are the default.

The control you want is the effort level, set in `output_config.effort`, which determines how much the model thinks. Its values are `low`, `medium` (the default), `high`, `xhigh` and `max`. Lower it to spend fewer thinking tokens, as in this Python SDK call:

```python
client.messages.create(
    model="claude-opus-5-6",
    max_tokens=16000,
    output_config={"effort": "low"},
    messages=[{"role": "user", "content": "..."}],
)
```

Thinking still runs at `low`, because Claude Opus 5.6 can't have it disabled.